Custom instructions for @Claude are concatenated across configuration levels in the order org → workspace → channel. The levels are the org-level agent, the workspace agent scope (an overlay for one Slack workspace) and the channel agent scope (an overlay for one channel). The `config-guide` skill of Anthropic's claude-tag-troubleshoot plugin states that a channel agent scope's instructions are appended after those of its parents and never replace them.